**Q: Can the TRES matching skill change my ledger without asking?**

It is told not to. The `tres-invoice-bill-matching` skill in the TRES Finance plugin for Claude Code instructs Claude never to run a mutation, meaning a GraphQL operation that writes data, without your explicit approval. Before any mutation, Claude is to show a summary table covering five items: Transaction, Invoice/Bill, Payment Account, Fiat alignment and Sync. It then asks "Apply these changes?" and proceeds only on a clear yes. An ambiguous reply does not meet that bar, so under the skill's rules nothing is applied until you plainly agree.